A language school's PHP site generates graded reading passages with Claude. Its continuation code guesses that a passage can't be resumed whenever a lookup throws an exception, which also hides real bugs.

Resumable Messages (beta, header `resumption-2026-10-08`) gives an explicit signal. A stopped response may include a resumption token, which a later request uses to continue the turn. After a stop at `max_tokens`, `server_timeout` or `pause_turn`, a response that lacks a token says so in its stop details: the `resumption` field there has the type `unavailable`. The code should test for that type and branch on it.

Spelling depends on the SDK language. The field is `stop_details` in the API, but the PHP SDK calls it `stopDetails`, as the Java SDK does. In the C# and Go SDKs the names are `StopDetails` and `Resumption`.